**`invalid_grant` on an `authorization_code` request**

`invalid_grant` refuses a code exchange at the Claude Platform OAuth (beta) token endpoint in several situations. The code may have expired or been used before. The approving person may have signed out. The customer may have approved the same scopes again while their connection has a refresh token. Finally, the code may not match the `redirect_uri` or the PKCE `code_verifier` that you sent, and that mismatch uses up the code.